**Decision guide: choosing a screenshot skill in the AppScreens plugin**

The AppScreens plugin in the Claude marketplace includes several skills for App Store and Google Play screenshots. Four of them can be told apart by what the user already has and what the user wants back. The descriptions below follow the plugin's listing.

**You want ideas from what other apps have published.** Use screenshot-inspiration. It finds published App Store and Google Play screenshots, feature graphics and Apple creative assets, and compares them by category, market or device. The output is a design brief that is short, sourced and original.

**You have material about your app and need screenshots.** Use appscreens. It accepts real app captures, a repository brief or an existing project, and turns that input into editable screenshots for either store. Its intended uses include screenshot creation, feature-release updates and reference-based redesigns.

**You have store screenshots and want feedback.** Use screenshot-audit. It reviews an app's App Store or Google Play screenshots and reports which one to fix first, along with the reason and the method. The request can be as small as one screenshot or one caption.

**You want to compare a change against the current version.** Use screenshot-ab-test. An A/B test sets a variant against an original, and this skill plans and sets up such tests, as well as campaign pages, for app store screenshots. It picks the one change to test and builds the variant. Creating an Apple product page optimization test is also possible, on the condition that AppScreens is connected.